`claudeCode.attachSelection` and `claudeCode.attachOpenFile` are VS Code settings that control whether your selected text and your open file's path are sent to Claude automatically. The first requires Claude Code v2.1.300 or later. Both apply to the Claude Code extension's chat panel and also to the Claude Code CLI when you run it in VS Code's integrated terminal. One behavior is not shared: only the chat panel withholds text you select in some excluded or ignored files.